Say a developer wants to pay for a customer's onboarding requests and have the customer's Claude organization pay for everyday use. The onboarding requests carry this in the Claude API request body:

```json
"billing_policy": {"bill_to": "self"}
```

The everyday requests use `user_profile` in place of `self`, which makes the linked customer pay. This switch is the `bill_to` setting of Linked billing, a beta feature whose header value `user-profiles-billing-2026-10-01` must accompany any request with `billing_policy`. The mix isn't possible if Anthropic has limited the developer's organization to billing customers.